All a podcast producer handed over was one sentence: "Prepare a research brief on each guest before recording." With no scoring guide and no sample brief, the developer planned to send the agent a plain chat message and hope for the best.

A missing rubric is no reason to skip an outcome in Claude Managed Agents (beta). An outcome, started with `user.define_outcome`, has a grader check the deliverable against a rubric so that the agent can revise it. A starter rubric can be drafted from the task description: 5-10 concrete criteria covering format, required content and quality floor, marked for later tuning. In Python:

```python
# Starter rubric: tune before relying on it
RUBRIC_MD = """
- Brief is a single Markdown file
- Opens with a biography of at most 150 words
- Lists the guest's three most recent projects
- Proposes ten interview questions
- Every factual claim has a link
"""
```

It is sent as `"rubric": {"type": "text", "content": RUBRIC_MD}`.